**Diagnosis table: "It worked in our other Anthropic organization"**

A company that already uses the Claude API and then sets up Claude Models on Google Cloud (Anthropic managed) ends up with two Anthropic organizations. Setup creates a new one, unconnected to the first. Many first-week surprises trace back to that split.

| Symptom | Explanation | Response |
|---|---|---|
| An uploaded file, skill, batch or Managed Agents resource is missing | These stay in the old organization | Look for them there; the new organization doesn't have them |
| A familiar workspace or Console setting is absent | Neither carries over | Configure the new organization separately |
| The company's Zero Data Retention arrangement is assumed to apply | It does not carry over | Treat the new organization as not covered by it |
| A beta limited to selected organizations is unavailable | The old organization's access isn't inherited | Obtain the same access for the new organization |
| A model request fails with a 404 `not_found_error` | The organization has no access to that model | Use another model |

Two further differences affect how a developer investigates.

The first is the Claude Console. On this platform it is reached from the Google Cloud console, and among the predefined roles only `roles/claude.admin` opens it. A developer holding `roles/claude.user` can make API calls but has to ask someone with Console access for values shown there, such as the workspace ID under Settings > Workspaces.

The second is the Admin API, most of which isn't offered on this platform. Administration scripts written for the old organization need checking before reuse.